# Questions and Answers: Math Lessons Above Grade 2 in the Claude for Teachers Lesson Planner

*Which representations does Anthropic's `k12-lesson-plan-creation` skill call for in the older grades?*
For lessons not confirmed as using Illustrative Mathematics (IM), grades 3–5 are problem-based with gradual release and bring array or area models into the Discuss phase. Grades 6–8 are problem-based and rely on ratio tables, double number lines and coordinate graphs. Grades 9–12 use mathematical modeling and save formal notation for Synthesize rather than Launch.

*What changes if the teacher uses IM?*
Claude is told to apply Compare and Connect, Stronger and Clearer Each Time and Think-Pair-Share, to name 2–3 SMPs (Standards for Mathematical Practice) verbatim in Section 1, and to write in a teacher-friendly, non-academic tone. MLRs (Mathematical Language Routines) follow Knowledge Graph recommendations. Otherwise MLR 2 (Collect and Display) goes in Explore, MLR 7 (Compare and Connect) in Discuss, and MLR 8 (Discussion Supports) wherever discussion needs support.

*How are practice problems chosen?*
The standard's structural cases are listed before any of `shared.p1`..`pN` is written, from the baseline every student must clear to the hardest case. Each listed case then appears as a numbered, required problem or as the exit ticket, labeled in that problem's `teacher` facet.

*Which cases count as hardest?*
The skill names those students most often get wrong. Decimal multiplication has a product smaller than both factors, rounding has a midpoint or just-below-boundary number, proportionality has a linear-but-not-proportional relationship, and the Pythagorean theorem has the missing-leg case. For K–2 story problems it is start-unknown.